**Setting when MCP tool search turns on in Claude Code**

Claude Code 2.1.7 deferred MCP tool descriptions automatically once they exceeded 10% of the context window. The point at which MCP tool search auto-enables became configurable in version 2.1.9. Users express the threshold as a context window percentage between 0 and 100, written as N in the `auto:N` syntax.